**Ruby SDK: which error classes should I rescue for specific HTTP statuses from the Claude API?**

Anthropic's Ruby SDK keeps them in the `Anthropic::Errors` module:

| Status | Class |
| --- | --- |
| 400 | `BadRequestError` |
| 401 | `AuthenticationError` |
| 403 | `PermissionDeniedError` |
| 404 | `NotFoundError` |
| 409 | `ConflictError` |
| 413 | `ContentTooLargeError` |
| 422 | `UnprocessableEntityError` |
| 429 | `RateLimitError` |
| 504 | `GatewayTimeoutError` |
| 529 | `OverloadedError` |
| Every 5xx | `InternalServerError` |

The last class isn't limited to status 500; it matches 504 and 529 as well. Rescue the narrower class first:

```ruby
begin
  # Claude API call
rescue Anthropic::Errors::OverloadedError
  # 529
rescue Anthropic::Errors::InternalServerError
  # remaining 5xx statuses
end
```